**Watching long file writes live on Bedrock in AWS GovCloud**

Claude Code users on Bedrock in AWS GovCloud began seeing long file writes appear while they were being made with the December 11, 2026 release, version 2.1.346. One condition applies: `ANTHROPIC_BEDROCK_BASE_URL` has to name the GovCloud host. Anyone who prefers not to have this live display can switch it off by giving the value `0` to `CLAUDE_CODE_ENABLE_FINE_GRAINED_TOOL_STREAMING`.